Task list items in Claude Code, the entries in Claude's to-do checklist for multi-step work, persist across context compactions. That persistence helps Claude stay organized on larger projects. The view's state carries over as well: leave the list expanded, and Claude Code restores the expanded view the next time you launch into a session that still has tasks, for example with `--resume` or `--continue`. This applies to sessions that have the task-tracking tools.